**Q: I'd like my Claude Code mod to decide which model each subagent uses. Which event do I hook, and does it cover every agent?**

Hook `agent.spawn`. It fires before an agent team teammate starts and before most subagents start, though not all of them. Inside the hook, where `e` is the event, pass a copy with your chosen `model` to `next`:

```js
next({ ...e, model })
```

Two cases won't take your choice. A fork keeps its parent's model. And on v2.1.299 or later the hook also runs when a finished or stopped subagent resumes, where Claude Code ignores a changed event passed to `next`, including a different `model`.